**I'm new to the financial-analysis plugin in anthropics/financial-services. If I run the ppt-template command and forget to give it a file, I assume it just falls back to some default design?**

No, it asks you for one. When no template file has been provided, the first instruction in the ppt-template command tells Claude to request it, with this wording: "Please provide the path to your PowerPoint template file (.pptx or .potx)".

Choose the file with some care. The command says the template should contain the slide layouts and branding you want to use, and that file is what gets analyzed and turned into a reusable PPT template skill. Either format, `.pptx` or `.potx`, is accepted.